**We still run Claude Opus 4.6 and Claude Sonnet 4.6 for batch jobs. Are they too old for the 300k output option?**

Both qualify. On the Message Batches API, the `output-300k-2026-03-24` beta header allows up to 300k output tokens on nine listed models:

- **Opus:** Claude Opus 5.5, Claude Opus 5, Claude Opus 4.8, Claude Opus 4.7 and Claude Opus 4.6
- **Sonnet:** Claude Sonnet 5.5, Claude Sonnet 5 and Claude Sonnet 4.6
- **Haiku:** Claude Haiku 5.5

The feature is in beta, it needs the header, and it covers batch requests rather than the synchronous Messages API. Check the list again before upgrading, since being newer doesn't put a model on it: Claude Opus 5.6, Claude Sonnet 5.6 and Claude Fable 5.2 aren't among the nine.